**Detecting demoted plugins in headless runs**

A headless Claude Code run can demote a plugin when that plugin's dependencies are not satisfied. Starting with the April 16, 2026 release, version 2.1.111, that situation was reported in the output of `--output-format stream-json`. The place to look was the init event, which carried an entry named `plugin_errors` whenever plugins had been demoted for unmet dependencies.